**Q: For the screenshot and preview settings in the Long-Horizon Coding Agent demo, I'm guessing I copy the values out of what the CDK deploy outputs. Correct?**

A: Correct. According to the deployment checklist in LEARNINGS.md of Anthropic's archived anthropics/riv2025-long-horizon-coding-agent-demo repository, four GitHub repository variables take their values from the CDK stack outputs:

- `SCREENSHOTS_BUCKET_NAME`
- `PREVIEWS_BUCKET_NAME`
- `PREVIEWS_CDN_DOMAIN`
- `PREVIEWS_DISTRIBUTION_ID`

The CDK infrastructure, deployed with `make deploy-infra`, covers ECR, S3 buckets, CloudFront and IAM roles, and the checklist places that deployment ahead of GitHub repository setup. These four are repository variables, set separately from repository secrets such as `AWS_ACCESS_KEY_ID`.